**Surely naming one specific tool is still allowed on Claude Fable 5.2, and only the "use any tool" mode went away?**

Both forced modes are gone. Claude Fable 5 takes four `tool_choice` types, and `claude-fable-5-2` keeps two of them:

| `tool_choice` type | Claude Fable 5 | Claude Fable 5.2 |
|---|---|---|
| `auto` | accepted | accepted |
| `none` | accepted | accepted |
| `any` | accepted | 400 error |
| `tool` | accepted | 400 error |

So `{type: "tool", name: "..."}` fails with the same 400 `invalid_request_error` as `{type: "any"}`. The token counting endpoint applies the same rule, which means code that estimates request size with a forced `tool_choice` needs updating too. For a turn that must not call tools, `tool_choice: {"type": "none"}` still works on Claude Fable 5.2.